**What a changed SSH host key can mean in Claude Desktop**

A changed host key, reported in Claude Desktop by messages such as `Host key changed`, has both a harmless and a dangerous explanation. The host key is the key that a machine presents to identify itself over SSH. A machine presents a new one after it has been rebuilt or reinstalled, but something that intercepts the connection presents a new key too. If you have connected to the machine before and nothing on it has changed, don't connect.